# Version numbers don't predict platform reach for compaction and preserved thinking

A developer might assume that models with the same version number, or from the same family, are offered in the same places. For compaction and preserved thinking on Claude, that assumption fails. The feature, in beta on the Messages API, lets thinking blocks remain valid in turns kept after the API summarizes older messages.

Start with the two 5.6 models. Claude Sonnet 5.6 is supported on five of the six platforms, among them Claude Platform on AWS and Microsoft Foundry (hosted on Azure). Only Amazon Bedrock leaves it out. Claude Opus 5.6 reaches four: the Claude API, Claude Models on Google Cloud (Google managed), Microsoft Foundry (hosted on Anthropic) and Claude Platform on AWS. It is listed for neither Amazon Bedrock nor Azure-hosted Foundry. The model whose coverage matches Claude Opus 5.6 exactly is Claude Fable 5.2, from a different family.

The 5.5 models do line up. Claude Opus 5.5, Claude Sonnet 5.5 and Claude Haiku 5.5 are supported on all six platforms. Haiku offers no version choice, since Claude Haiku 5.5 is the family's only entry.

Three platforms remove the guesswork: the Claude API, Claude Models on Google Cloud (Google managed) and Microsoft Foundry (hosted on Anthropic). They publish an identical list of nine models, the longest for this beta:

| Family | Versions |
| --- | --- |
| Claude Fable | 5.2, 5.1 |
| Claude Mythos | 5.2, 5.1 |
| Claude Opus | 5.6, 5.5 |
| Claude Sonnet | 5.6, 5.5 |
| Claude Haiku | 5.5 |

On the other three platforms, check the specific model and version before depending on the feature.